At a boutique practice, the managing partner has one worry about adopting AI: her team handles matters its own way, and each client adds requirements, so a tool with one fixed process would not fit. Anthropic's customer story about Legora, a legal technology company that uses Claude throughout its platform, addresses this concern. It says that Claude's flexibility enables Legora users to create custom workflows tailored to specific legal practices and client requirements. The story contrasts this with rigid AI solutions that force companies into predefined patterns. In Anthropic's description, it is Legora's users who create these workflows. The story also notes that Legora's agentic workflows adapt to different practice areas and case types.